**Can I hand my skill's files directly to the agent-creation call in Claude Managed Agents, or put the skill's name in `skill_id`?**

A custom skill is attached by ID, and that takes two steps. First, create the skill by uploading it to your workspace. The call returns an ID of the form `skill_*`. Second, reference that ID in the `skills` array when you create the agent:

```json
{"type": "custom", "skill_id": "skill_01AbCdEfGhIjKlMnOpQrStUv", "version": "latest"}
```

Short names such as `xlsx` are the identifiers for Anthropic's pre-built skills, which need no upload. For a skill that you wrote, `type` is `custom` and `skill_id` is the value returned at creation. This flow is part of the Managed Agents beta. It doesn't apply on Amazon Bedrock, where agents get skills from folders without the Skills API.